The manager of a ceramics studio wants a quiet, spare print for the entrance wall. She worries that any round of improvement will mean extra ornaments and effects crowding the design.

Anthropic's canvas-design skill, found at `skills/canvas-design/SKILL.md` in the anthropics/skills repository, directs Claude the other way. The skill has Claude write a design philosophy (a short manifesto for an aesthetic movement), express it as a .pdf or .png, and then take a refinement pass. For that pass, Claude is told to avoid adding more graphics. It is to refine what has been created and make it "extremely crisp", while respecting the design philosophy and the principles of minimalism entirely.

The skill names two moves to pass over: adding a fun filter and refactoring a font. In their place, Claude is to consider how the existing composition can become more cohesive with the art.